A data engineer named Oskar is assembling the history of each GitHub link in his company's Claude organization. He matches records by repository name, and the join loses rows wherever the name is empty.

A better key exists in the Compliance API activity feed. The `claude_github_integration_created`, `claude_github_integration_deleted` and `claude_github_integration_updated` activities from `GET /v1/compliance/activities` record a GitHub integration being enabled, disabled or reconfigured. All three identify the integration with `integration_id`, a string holding a tagged ID such as "claude_sync_source_01HX...".

`integration_id` is not marked optional in these types, while `repository_name` is optional and can be null. Oskar should group by `integration_id`. He shouldn't use `id` for this purpose, because that is a separate, optional field on the activity.